Marta has just run her first test suite against the Claude Code plugin that she wrote for her team's release notes. The terminal output has scrolled away, and she wants to know whether anything was saved to disk.

It was. `claude plugin eval`, the shell command in Claude Code v2.1.269 or later that scores a plugin against test cases, saves its results on every run that has at least one case. It creates a `results/<timestamp>/` directory inside the eval directory, with two files in it: `aggregate-result.json` and `report.html`.

The location depends on how Marta named the target. With a path, as in `claude plugin eval .`, the directory is under the plugin. When she passes a plugin by name, it is under her current directory. The `--output-dir <dir>` option sends both files to a place she chooses.